To check whether a Claude model is covered by tooling that finds and answers Safety Cases from Anthropic, compare its ID with these twenty. The version 5 IDs are `claude-fable-5-2`, `claude-mythos-5-2`, `claude-fable-5-1`, `claude-mythos-5-1`, `claude-fable-5`, `claude-mythos-5`, `claude-opus-5-6`, `claude-opus-5-5`, `claude-opus-5`, `claude-sonnet-5-6`, `claude-sonnet-5-5`, `claude-sonnet-5`, and `claude-haiku-5-5`. The version 4 IDs are `claude-opus-4-8`, `claude-opus-4-7`, `claude-opus-4-6`, `claude-sonnet-4-6`, `claude-opus-4-5-20251101`, and `claude-haiku-4-5-20251001`. One more, `claude-mythos-preview`, completes the set. These are the models that the beta Safety Cases API supports.